A file path reference in Claude Code is a prompt that names a file's location instead of including its text. When Claude Code is given a path, Claude opens the file, reads selectively and concentrates on the part the user cares about. Rather than pasting the contents of `auth.ts`, a user can write:

```
look at the validateToken function in src/auth.ts
```

Pasted text behaves differently: it remains in context, in full, until the session ends. The path should be written bare when the goal is saving tokens, because an @ prefix injects the entire file plus its `CLAUDE.md` tree.